An SVG diagram, an MP4 clip, and a FLAC track made by Claude in the code execution sandbox all download signed from the Files API on the Claude API, while a spreadsheet, a PDF, or a plain text file from the same run does not. Format is the reason. Other signable formats include PNG, JPEG, GIF, WebP, TIFF, HEIC, AVIF, MOV, MP3, WAV, and M4A. A photo you upload yourself is stored unmodified, with whatever credential it had. The signature in question is the C2PA Content Credential.